Request and response payloads stay unreadable to the transport provider when Claude Platform calls your servers through an MCP tunnel (research preview). The reason is inner TLS: it runs from Anthropic's back end to your proxy and ends there with a certificate held by you alone. Connection metadata, unlike payloads, does reach the provider whose network the tunnel runs on, which is Cloudflare.